The Messages API is traceable with OpenTelemetry through the Anthropic SDK wherever that SDK feature is supported. Seven platforms make up the list: the Claude API, Claude Platform on AWS, Claude Models on Google Cloud (Anthropic managed), Amazon Bedrock, Amazon Bedrock (bedrock-runtime), Claude Models on Google Cloud (Google managed), and Microsoft Foundry. On each one the status is Available and all models are included. In this feature, called SDK tracing, the SDK emits a span inside your application for each request that it sends, and your application's OpenTelemetry exporter delivers the spans to your observability platform.